How many thinking tokens should an agent get when its steps range from trivial to difficult? The same question comes up for a service whose traffic mixes routine requests with hard ones. Claude Platform removes the need to answer it: Claude looks at each request on its own and settles whether to think and for how long, with no budget supplied by the developer. Hard work gets reasoning and simple work keeps its speed. The feature is called adaptive thinking.